An archivist named Lindiwe has an old loan request form that exists only as a scan. When Claude tries to read its layout, no recognizable words come back for the labels. She asks whether the form can still be filled.

It can, through the fallback in FORMS.md of the pdf skill, part of the anthropics/skills repository. For PDFs without fillable fields, Claude first tries structure extraction with `extract_form_structure.py`, because coordinates from the PDF structure are more accurate. Approach B, Visual Estimation, is for the case where the PDF is scanned or image-based and that extraction found no usable text labels. FORMS.md gives one example of unusable output: all text showing as "(cid:X)" patterns. Under Approach B, Claude converts the pages to images and works out each field's position from them, which suits Lindiwe's scan.